**Briefing: when TRES and DeBank list different entries for a wallet**

The `tres-asset-balance-validation` skill, shipped in the TRES Finance plugin for Claude Code, validates EVM wallet balances in TRES Finance against DeBank. The two systems do not always list the same entries for a wallet, and the skill's report handles each kind of mismatch in a set way.

**The baseline.** The skill states that DeBank's `all_token_list` endpoint does not aggregate native tokens such as ETH and BNB across chains. Each chain has its own entry, identified by a `chain` field, so a multi-chain TRES balance normally has a counterpart for each chain.

**Fewer DeBank entries for the same symbol.** DeBank may merge certain bridged token balances and return fewer entries than TRES has. Only under that condition does the skill add TRES balances together across chains. It treats this as a rare fallback and attaches a note to the result, for example `"Aggregated: ETH (eth) + ETH (arb)"`.

**An asset only in TRES.** When TRES holds an asset that is not found in DeBank, the row receives the Missing badge, which is grey (`#6b7280`).

**An asset only in DeBank.** When DeBank shows an asset that TRES does not track, the row receives the Untracked badge, which is blue (`#3b82f6`).

**A DeFi position token.** Tokens that belong to a DeFi position, such as a lending or liquidity pool holding, receive the purple Position badge (`#a855f7`). This badge applies whether or not TRES has data for the position.